**Memo to team leads: separate Claude Platform workspaces for engineering, data science and support**

Starting next quarter, each department gets its own workspace in our Claude Platform organization. A workspace has its own members, API keys and limits, which lets us allocate costs and control access by team.

**The arrangement.** Engineering receives developer access. Data science receives its own API keys. Support receives limited access for its customer tools.

**What we need from you.** Send a list of names with a role for each. Members whose organization role is user or developer are not placed in the new workspaces automatically, so an administrator adds each person to each workspace manually. Choose among Workspace Admin, Workspace Developer, Workspace Limited Developer and Workspace User. Someone who works with two departments must appear on both lists.

**Shared automation.** For scheduled jobs, request a service account key. It keeps working if the person who created it is removed, and it stops in a workspace shortly after the service account is removed from that workspace.

**Tell us if you use a cloud platform.** This plan rests on workspace roles and API keys, and both work differently on Claude Models on Google Cloud (Anthropic managed) and on Claude Platform on AWS. Any team that uses either should say so now, so that we account for the differences before planning its workspace.

**After launch.** We will set spend and rate limits per workspace to prevent unexpected costs and divide resources fairly, ask you to review your member list periodically, and follow each workspace's consumption through the Usage and Cost Analytics API.